**I've run investigations for years and don't want to hand them to a black box. Am I right that an analyst can still steer Charlotte AI while it's working?**

You're right. CrowdStrike Charlotte AI, the Claude-powered agentic security analyst from CrowdStrike, supports human-agent collaboration in investigations. The work happens in what its Claude Marketplace listing calls a "dynamic canvas", which fuses analyst expertise with autonomous reasoning. Analysts guide an investigation in real time, and the listing names two ways of doing so: injecting context and setting priorities. It says that this guidance drives "sharper, faster analysis." An experienced investigator therefore supplies knowledge and direction during the investigation, while Charlotte AI contributes the autonomous reasoning.